The Cafeteria connector for Claude has a path for questions that Cafeteria's young-consumer data doesn't cover. In that case it can show the user an offer for a custom research table. Seeing the offer does not send anything: the request goes to the Cafeteria team only if the user asks for it. Notifying the team about that requested table is the connector's only write action.